**Why a customer's token returns `authentication_error`**

A 401 `authentication_error` on a customer's access token, in Claude Platform linked billing (beta), means that the token no longer works. It expired, a refresh replaced it, or it was revoked. Read `error.message` with care: refreshing revokes the earlier token as well, so "revoked" appears in ordinary cases too. The word alone doesn't show that the connection, the record tying the customer's Claude organization to your user profile, has ended.